**Public list prices as a requirement for budgeted sessions**

Public list price is what a Claude Managed Agents (beta) session budget measures spend with, so the budget can track only consumption that the platform can price. Creating a budgeted session fails with a 400 error when a model lacking a public list price is used by any of these:

- the session's agent
- an agent in the `predefined_agents` list of `subagents` or `workflows`
- the advisor set in the agent's multiagent configuration

The error message states that no list price is available for the model.